# Briefing: Atlassian's use of Claude for AI agents

**The company.** Atlassian is a large software company based in Australia. It makes Jira, Confluence and more than 20 other products that teams use to plan, build and ship work together, and over 350,000 customers worldwide use them.

**The demand.** Anthropic's case study of Atlassian distinguishes chatting with an assistant from delegating to an agent. A chat assistant that summarizes a thread or drafts an update still leaves the work to a person. Atlassian's customers want an agent to take over consequential, repeatable jobs: reviewing incoming contracts as a first line of defense, triaging support tickets and surfacing new sales leads. That is a higher bar than chat. Sherif Mansour, Head of AI at Atlassian, framed the company's next task as a question: "How do I make sure agents are an equivalent customer of our software?"

**Claude's role.** According to the case study, Claude handles the most complex and long-running of this work, on a platform built with Google Cloud. Atlassian assigned Claude to the workloads where a wrong answer costs the most. For Atlassian's reasoning tiers, three qualities stood out: consistent instruction-following, strong long-context handling and dependable tool orchestration. Mansour made the claim about the Claude models as a group, saying that they "are better at following complex instructions consistently and handling larger amounts of context without losing important details, especially where quality and trust matter a lot."

**The scale.** The case study reports that more than 5 million agents ran in customer business workflows in a single month, and that the number keeps climbing as customers place agents in more loops across their workflows. Claude drives the most complex of those experiences.